**Q: Our onboarding job asks Anthropic whether each customer is still linked. Some lookups fail with 400 and others with 404. Are those the same problem?**

No, the two codes have different causes. In Linked billing, part of the Claude Platform OAuth beta, the status check is `GET /v1/user_profiles/{id}`, where the ID (`uprof_…`) names the user profile that you created for the customer.

A `400` means one of two things about the request: either the `oauth_app_id` value isn't in the form of a client ID (client IDs look like `clid_01ABcDeFgHiJkLmNoPqRsTuV`), or the beta header is missing.

A `404` means that the user profile doesn't exist. For those lookups, compare the ID in the path with the profile ID that you stored when you linked the customer.